**Q: Where on the Anthropic Python client do Claude Tag Bundle plugins live? Autocomplete has me lost.**

Look under `client.beta.organization.claude_tag.bundles.plugins`. Its `retrieve` method takes the Bundle ID and returns the Bundle's plugins. Its `update` method takes the Bundle ID plus a complete `plugin_ids` list, and that list replaces the old one, so any plugin you omit is removed.

This prints the plugins that a Bundle holds:

```python
client = anthropic.Anthropic()

result = client.beta.organization.claude_tag.bundles.plugins.retrieve(
    "capp_011CZkZjLP1cWxj5EtMmdgbq"
)

for plugin_id in result.plugin_ids:
    print(plugin_id)
```

These methods call the Claude Tag API, which is in beta and open only to Claude Enterprise organizations. Put an Enterprise Admin API key in `ANTHROPIC_API_KEY`.